**Q: A teammate told me defining `WIN32` is optional for a Zoom Windows SDK project and I can leave it out. True?**

A: That's mistaken, according to the Zoom plugin's build-errors guide in Anthropic's knowledge-work-plugins repository, which lists `WIN32` as a required definition in project settings for correct SDK interface behavior. The Zoom Windows SDK uses `#if defined(WIN32)` to include platform-specific methods conditionally, so the set of methods in an interface depends on whether that macro is defined. The guide names two results of leaving it out: you will miss required methods, or your class will have methods that don't exist in the interface. One example of a conditional method is `onAppSignalPanelUpdated` on `IMeetingServiceEvent`, which the guide marks as required when `WIN32` is defined.